# How to record the requirement and the finding so an NCR clears the handoff

These steps follow the NCR (nonconformance report) contract of the claude-for-manufacturing plugin in the GitHub repository anthropics/claude-plugins-official, under which `ncr-writeup` produces the record and `root-cause-capa` consumes it.

1. **Cite the requirement precisely.** Fill in `requirement_cited`. The contract's made-up sample NCR uses five fields, `source`, `document`, `locator`, `characteristic` and `stated_value`, to mark the exact place in a customer drawing where the violated requirement appears.

```yaml
requirement_cited:
  source: "customer drawing"
  document: "4471-B-drawing.pdf"
  locator: "p2, datum B, 4x mounting holes"
  characteristic: "true position"
  stated_value: "0.002 in max"
requirement_not_locatable: false
```

2. **Expect a stop if the citation is null.** Setting `requirement_not_locatable` to true does not let the record through. `root-cause-capa` blocks and points back to `ncr-writeup`, because nonconformance is always against a requirement. A null citation with the flag left false is blocked too, since the producer did not follow its own rule.

3. **Supply measurements where they exist.** Each entry carries the characteristic, measured value, nominal, tolerance, unit, gage and source reference:

```yaml
measurements:
  - { characteristic: "true position", measured: "0.0041", nominal: "0", tolerance: "0.002 max", uom: in, gage: "CMM-01", source_ref: "inspection-20260907.xlsx:r88" }
is_subjective: false
```

If the list is empty, `root-cause-capa` degrades rather than blocks: it works from the condition as described, and an SPC (statistical process control) drift check is not possible.

4. **Label opinions.** Set `is_subjective` to true for a finding like "surface looks wrong". The consumer then leaves out computed pattern checks that depend on a measured characteristic and explains the omission.